`allow`, `deny` and `require_approval` are the three values of `action`, a field in the Activity Feed events that Claude Tag records for proxy rules. A proxy rule is a domain entry, or the hosts and paths that get a Bundle credential. The field appears in `ccr_agent_proxy_rule_created` and `ccr_agent_proxy_rule_updated`. An allow entry is reported as `allow`, a block entry as `deny`, and an entry that requires approval as `require_approval`. These events are the same whether the change came from claude.ai or from the Claude Tag API, which is in beta and limited to Claude Enterprise organizations.